**In Claude for Manufacturing's `ncr-writeup` skill, does an "escape" count as soon as suspect parts are located at the customer, even if they haven't been installed?**

Yes. The `ncr-writeup` skill in Anthropic's Claude for Manufacturing plugin defines an escape as a nonconforming part that reached a customer. The trigger comes from containment, the step that places suspect parts at their locations. An escape is triggered the moment containment places any suspect quantity at either of these two values:

- `at_customer`
- `installed_at_customer`

Either value is enough, so installation is not required, and the wording "any suspect quantity" sets no minimum amount. The skill then has a customer notification draft produced automatically as the next output.